**400 error right after returning a tool result, thinking enabled. What should I check first?**

Compare the assistant message you sent with the one the Claude API gave you. In a tool loop, three kinds of handling produce a 400 error: editing a thinking block, putting the blocks in a different order, and dropping only some of the blocks of a run. Next, look for a filter on block type. Code that passes `thinking` blocks through but discards `redacted_thinking` blocks makes the turn incomplete, which can return a 400 error as well. The remedy in every case is to resend the assistant message unchanged, with both block types in their original order. Deleting every thinking block isn't a fix, because Claude then loses the reasoning behind its call, even if the error disappears.